The Profit and Loss report, as the month-end-prep skill in Anthropic's small-business plugin uses it, is pulled from QuickBooks through the QuickBooks connector with three settings. The date range runs from the first day to the last day of the target month. All accounts are included. The accounting method is Accrual, with one exception: the skill has Claude depart from Accrual when the user has said that they run cash-basis.